A developer of an interactive fiction game on `claude-opus-5-6` added the edit `{"type": "clear_thinking_20251015"}` to his requests, planning to tune it later. He assumed that nothing would change, because Claude Opus 4.5 and later keep all prior thinking by default. Earlier turns' thinking is now being cleared.

The edit is thinking block clearing, a strategy of context editing on the Claude API (beta, header `context-management-2025-06-27`). The per-model default applies only to requests that leave this strategy out. Once the strategy is present without `keep`, the request gets `{"type": "thinking_turns", "value": 1}` on every model, even one whose own default keeps all thinking.

He has two fixes. Removing the edit restores the per-model default. Stating `keep` explicitly also works, as in this entry for `context_management["edits"]` in Python:

```python
{"type": "clear_thinking_20251015", "keep": "all"}
```